**Q: We're about to step through Claude models and effort levels to cut costs. My plan was to work out eval variance afterwards, once we have finalists. Any problem with that?**

Reverse the order and measure the noise bar, meaning how far scores move when nothing changes, before the walk starts. Two decisions during the walk need that number. One is the margin on your quality floor: whether a configuration passed clearly or only within noise. The other is the promotion rule: whether a passing configuration may replace the incumbent, your current best, or needs another run first. There are two ways to get the number. You can repeat runs of the incumbent configuration, or you can compute pass@k over results files you already have. Measured late, the number arrives after those decisions have been made without it.